Teachers using a gradebook app upload score spreadsheets and ask Claude for averages and distributions. The developer would like Claude to compute the numbers by running code instead of estimating them, and wants to know what would be kept afterward, since the app's Claude API organization has a zero data retention (ZDR) arrangement.

The code execution tool (`code_execution` on `/v1/messages`) runs code in persistent containers, and container data is retained for up to 30 days. The tool is not eligible for Legacy ZDR, for Enterprise Frontier Safeguards ZDR (EFS ZDR, in beta) or for HIPAA readiness, so data processed with it falls outside those arrangements.

If the computation must stay inside the arrangement, the client-side bash tool (`bash`) runs in your own environment and is eligible for both ZDR and HIPAA readiness.